After his company moved its reporting to BigQuery, a finance engineer finds that a customer search which ran fine on PostgreSQL is now rejected before it returns a single row. The line at fault is this one:

```sql
column ILIKE '%pattern%'  -- case-insensitive
```

The `sql-queries` skill in Anthropic's Data Analyst plugin (`anthropics/knowledge-work-plugins`) tells Claude that a syntax error calls for a check for dialect-specific syntax. A dialect is one database's own variant of SQL, and a keyword that one dialect accepts may be missing from another. The skill gives two examples. `ILIKE`, the case-insensitive pattern match, is not available in BigQuery, which explains this engineer's failure. `SAFE_DIVIDE` shows the reverse case: it exists only in BigQuery, so a query that uses it needs changing before it runs on Snowflake, Databricks or PostgreSQL.